Registration for a regional chess league opens on Monday morning, and the developer of its game-commentary tool wants every club to connect its own Anthropic organization and pay for its own Claude usage from that hour. She has blocked out days on the calendar for an approval wait.

Her company receives invoices from Anthropic for its API usage and doesn't buy prepaid credits, which is invoiced billing. For such an organization, a Linked billing app (part of Claude Platform OAuth, a Beta Service that might not be suitable for production use) gets no Anthropic review. It is live as soon as it is published, so she can drop the waiting days and publish from the Claude Console on Monday itself. From that moment any eligible customer can link. She needs the Admin role, and client authentication must already be set up.